A retail chain's nightly job prunes old store-opening channels from Claude Tag. Two entries keep failing with `400`, the responses carry no `error_code`, and turning Claude off changes nothing.

The Claude Tag API (beta, Claude Enterprise organizations only) answers a channel removal this way in two cases, and it removes nothing in either:

| Case | What to do |
| --- | --- |
| The channel is a Slack group direct message. | Skip it. |
| The channel has certain settings that an organization owner manages in claude.ai, such as a restricted runner pool. | Ask an organization owner to remove the channel in claude.ai. |

Both cases apply to every organization, whether Claude is on or off, which explains why the switch made no difference. The job should drop group direct messages from its queue and pass the other channels to an owner. A group direct message is identified by the rejected request's error message.